# Threat-model worksheet: who can touch an EFS bucket in AWS?

This worksheet walks through the actors around an Amazon S3 bucket used for customer-owned storage under Enterprise Frontier Safeguards (EFS), which is in beta. It assumes the settings in Anthropic's setup file.

**Anthropic.** Access runs through IAM roles that you create. Anthropic assumes them from AWS account `804820989669` and works in Amazon S3 and AWS KMS as those roles. The bucket's KMS key is administered by your account, and its key policy mentions neither Anthropic nor the roles.

**Anthropic's account as seen by a resource control policy (RCP).** If an RCP denies AWS STS actions to outside principals, that account needs an exception. A reviewer may prefer something tighter than exempting the entire account. A narrower exception should be enough, yet the account-wide one is the only form with which Anthropic has seen **Test setup** pass in the Claude Console.

**The public, and clients without TLS.** Public access is blocked, ACLs are off (`BucketOwnerEnforced`), and requests lacking TLS are refused.

**Look-alike roles.** Any IAM role whose name begins with `anthropic-efs-` and that isn't one of this setup's roles is refused by the bucket policy. Your own roles, including the one that deploys the file, must keep that string out of their names and paths.

**Colleagues in the same AWS account.** Anyone who can create IAM roles, or who holds wide Amazon S3 and AWS KMS permissions, can read Transcripts and Safety Case files, delete files, and cut Anthropic off. Versioning is on and permanent version deletes under `slab/` are denied, but S3 Object Lock is off.